Once a conversation on the Claude API has been summarized, the application can continue it by replacing the summarized messages on later requests. Order matters: the replacement goes first. The item that stands in for those messages is the signed compaction block, returned by on-demand compaction, the beta feature for select models that Anthropic announced on September 14, 2026.